`auth.refuse_server_api_key` controls whether a self-hosted Claude Managed Agents server refuses the server API key on every route. Its default is `false`, and it's file only, with no environment variable. A value of `true` needs at least one OpenID Connect issuer in `auth.issuers`, the list of issuers whose tokens the server accepts. Once the setting is `true`, every admin CLI command that takes the key fails.

```yaml
auth:
  refuse_server_api_key: true
  issuers:
    - name: corp
      issuer_url: https://login.example.com
      audiences: [agents-server]
      roles:
        - group: platform-admins
          role: admin
```